Twelve thousand activities in one hour cannot arrive in a single response from Claude Platform's Compliance API Activity Feed, since a page holds at most 5,000. A response with `has_more: true` tells the client that further pages might exist for the range set by `created_at.gte` and `created_at.lt`. One option is to query shorter ranges. The other is to keep requesting pages of the same range, stopping only once `has_more` turns `false`, with each request carrying the prior response's `last_id` in `after_id`.